# Forum thread: some sessions stopped, others kept going

**Question.** Our Claude Managed Agents agent is saved with this `model`:

```json
{"id": "claude-opus-5-6", "inference_geo": "us"}
```

An admin removed `"us"` from the workspace's `allowed_inference_geos`. Most of our running sessions now refuse turns, and we can't create new sessions from the agent. A few older sessions don't seem to carry the pin at all. What is going on?

**Answer.** `inference_geo` pins the geography that serves the agent's model requests, and it takes `"us"` or `"global"`. The pin isn't approved once and then forgotten. It is tested against the allowlist at agent save, at session creation and again on each turn. Once the list excluded `"us"`, your pinned sessions started failing the per-turn test, and session creation fails for the same reason. No grace applies to older pins: workspaces count on them for compliance, so they aren't grandfathered.

For the odd sessions, check how they were created. A per-session `model` override swaps out the agent's `model` object completely. An override such as `{"id": "claude-opus-5-6"}` has no `inference_geo`, which clears the pin for that session. Its requests then follow the workspace's default inference geo. Had the override included `"inference_geo": "us"`, the pin would have been applied and the session would be refusing turns like the rest.

**Follow-up.** A colleague got a 400 when saving a pin on another model. Same cause?

**Answer.** Not necessarily. Setting `inference_geo` on a model that lacks geographic inference pinning returns a 400, so confirm the model's support as well as the allowlist.